**September 1, 2026 cutoff for withheld instructions: is that the date a data move began or the date it completed?**

It is the start date, measured in UTC. The Compliance API user preferences endpoint (beta, Claude Enterprise organizations only) withholds `conversation_preferences` and `cowork_global_instructions` together for any member who began moving their personal account's data into an organization before September 1, 2026.

Completion plays no part, so a move that never finished still counts. It also makes no difference whether the move came through a domain claim, which is a request to either move personal data into an organization or start fresh. The destination can be any organization, including one outside your parent organization. Such members are left out by default and appear with two `null` values when you pass `include_unset=true`.